A Bay Area product designer heard from a colleague that Anthropic had recently gathered builders in person for a hackathon, but she also saw a post about winners of a virtual event and cannot tell whether these are the same thing. They are two separate hackathons. The in-person one was Claude Build Day, which Anthropic hosted in the week before June 15, 2026. Builders got together in San Francisco to put their ideas to work using Claude Opus 4.8.

The virtual one was the Built with Opus 4.7 Claude Code hackathon. On June 15, 2026, Anthropic published interviews with its winners and said it was still waiting to see what the Claude Build Day participants had built. The model version tells the two apart: Opus 4.8 for Claude Build Day in San Francisco, and Opus 4.7 for the virtual hackathon.